`autoMemoryDirectory` is a Claude Code setting that configures a custom directory for auto-memory storage. It was introduced in version 2.1.74 on March 12, 2026. A related memory change followed one day later in version 2.1.75 (March 13, 2026), which added last-modified timestamps to memory files. The timestamps were meant to help Claude reason about which memories are fresh and which are stale.